# How to write reproduction steps for an engineering escalation

Anthropic's customer-escalation skill, in the customer-support plugin of the anthropics/knowledge-work-plugins repository, calls good reproduction steps the single most valuable thing in a bug escalation.

**Confirm the reason first.** The skill groups escalation reasons under Technical, Complexity, Impact, Business, Time and Pattern. A confirmed bug needing a code fix is Technical, as are a needed infrastructure investigation and data corruption or loss. Complexity covers issues beyond support's ability to diagnose, issues requiring access that support doesn't have, and custom implementations.

**Check the destination.** The L2 → Engineering path runs from senior support (L2) to the engineering team that covers the relevant product area. It handles confirmed bugs, infrastructure issues, code changes and system-level investigation.

**Write the steps using seven practices.**

1. Start from a clean state by describing the account type, configuration and permissions.
2. Be specific. Write "Click the Export button in the top-right of the Dashboard page" instead of "try to export".
3. Give exact values, such as specific inputs, dates and IDs, in place of "enter some data".
4. Record the environment: browser, OS, account type, feature flags and plan level.
5. State the frequency, whether always reproducible, intermittent or only under certain conditions.
6. Attach evidence such as screenshots, the exact text of error messages, network logs and console output.
7. List what has been ruled out, for example "Tested in Chrome and Firefox — same behavior" or "Not account-specific — reproduced on test account".

**Complete the package.** Besides the full reproduction steps, the engineering escalation should carry environment details, logs or error messages, business impact and the customer timeline.